A researcher comparing models in Claude Code wants each one to run at whatever effort the API would choose for it, with no level imposed from her side. Her settings file already contains an `effortLevel` value, and she doesn't want to edit it before every comparison.

The environment variable `CLAUDE_CODE_EFFORT_LEVEL` handles this. Besides the explicit levels (`low`, `medium`, `high`, `xhigh`, `max`), it accepts `auto` or `unset`. With either of those two values, Claude Code sends no effort level at all, and the API applies its own default for the model in use. Because the variable takes precedence over the `effortLevel` and `modelSettings` settings as well as `--effort` and `/effort`, her file can stay unchanged.

```bash
export CLAUDE_CODE_EFFORT_LEVEL=auto
claude
```

Writing `unset` in place of `auto` gives the same result.